The `type` field on each content block of a Messages API response is what code calling Claude Haiku 5.5 should use to find the answer. A response holds a list of content blocks, and code that reads the first one as the reply has to change during migration from any earlier Haiku model. The change goes with the new thinking behavior: Claude Haiku 5.5 runs adaptive thinking whenever a request omits `thinking`.